`print(response.model, response.stop_reason)` reports how a client-side refusal retry ended. Run after a Python loop that sends one Claude API request to `claude-haiku-5-5` and then to `claude-sonnet-5-5`, it shows the model behind the last response and that response's stop reason. When the first model declines and the second answers, the line printed is:

```text
claude-sonnet-5-5 end_turn
```

The name is that of the second model, and the stop reason is `end_turn` where the declined attempt had `refusal`.